**When does my Claude plugin need an MCP connector? And who runs the thing behind it?**

Include an MCP connector when Claude has to reach your product or your data. If your plugin only teaches Claude a workflow, it can go without one, because a plugin made of skills alone is complete. The connector points at an MCP server, and that server is yours: you build it and you host it. For example, a team that wants Claude to look up records in its own service would implement an MCP server for that service, host it, and reference it from the plugin, the package people add to Claude.